**Five misconceptions about Claude API user profiles**

A user profile stands for one end customer, and its `uprof_` ID on a request attributes that request to the customer.

**"One create call makes one profile."** Not always. An SDK retry after a timeout can leave two. Keep and send just the ID that came back in the response. The other one is harmless, and deleting it is allowed.

**"Any profile can be deleted directly."** A profile attached to a workspace can't be deleted until the workspace is archived, and there is no way to reverse archiving.

**"Counting tokens needs no ID."** It matters for `passthrough` profiles, the type for companies that buy API access from you. When a conversation alternates between a `passthrough` ID and a different ID or none, the count can skip thinking blocks from earlier turns. Include the ID on token counting requests.

**"The `null` row in the usage report equals my missed requests."** The report comes from the beta Usage and Cost Analytics API and measures attribution on the Claude API and Claude Models on Google Cloud (Anthropic managed). Grouped by `user_profile_id`, its `null` row also includes non-request usage such as code execution container time. Add `product` as a grouping and disregard rows where `product` is `null`. When the `null` row is the only row, the report might be omitting your profiles, so verify another way, such as counting IDs in your own logs.

**"A wider, fresher range gives a better answer."** A long range may time out, and it folds in requests made before you began sending IDs. Very recent traffic may be absent, since data typically takes up to 4 hours to appear and sometimes up to 24.